**Q: I copied the permissionDecision JSON from my PreToolUse hook into a Stop hook. Isn't the decision format the same for all Claude Code events?**

It isn't. The JSON that a hook prints to stdout follows a pattern set by its event:

| Event | Decision field |
| :- | :- |
| `PreToolUse` | `hookSpecificOutput.permissionDecision` |
| `PostToolUse`, `Stop` | top-level `decision: "block"` |
| `PermissionRequest` | `hookSpecificOutput.decision.behavior` |

A `Stop` hook, which fires when Claude finishes responding, therefore needs `decision` with the value `"block"` at the top level of the JSON object. The same goes for `PostToolUse`, which fires after a tool call succeeds. Hooks with `type: "prompt"`, which run a single-turn LLM evaluation, handle output differently.